**Environment variables for Claude SDK tracing**

*Env vars for Claude's OpenTelemetry SDK tracing. Where?*

They are on Claude Platform's SDK tracing page, `https://platform.claude.com/docs/en/manage-claude/opentelemetry/sdk.md`. That page gives the environment variables next to the SDK options, and it also has the two setup pieces: the install command for each language and the tracer provider setup. Since install commands are given per language, pick the one for the Claude SDK language that your service uses. Claude Platform docs URLs ending in `.md` return Markdown, so you can read the page from a terminal:

```bash
curl https://platform.claude.com/docs/en/manage-claude/opentelemetry/sdk.md
```